After a week with a custom animated cat on his Claude desk pet, Andrej is tired of it. Whenever nothing urgent is going on, the cat repeats the same short tail flick, and he has two more clips he would like to mix in.

On Anthropic's claude-desktop-buddy device, a custom character comes from a character pack, a folder of GIFs described by `manifest.json`. Each value in the manifest's `states` object can be a single filename or an array of filenames. These two entries show both forms:

```json
"sleep": "sleep.gif",
"idle": ["idle_0.gif", "idle_1.gif", "idle_2.gif"],
```

Arrays rotate: each time a GIF reaches the end of its loop, the device advances to the next one. Listing his three clips under `idle` gives Andrej an idle activity carousel, so the home screen doesn't loop one clip forever.